**No warning after a restart**

Jonas, a bioinformatics researcher, saw a policy warning in his Claude Desktop session on the institute's compute server. He restarted the app, the warning was gone, and he told his admin the problem was solved.

It may not be. In SSH remote sessions, Claude Desktop 3.6556.1 or later asks Claude Code on the host which permission rules apply. After Claude Desktop restarts, a session doesn't show the warning again until Claude Code has answered again.

Silence has other causes too. Neither the message nor its collector event, `desktop_ssh_policy_check_failed`, appears if the host's Claude Code version doesn't report its permission rules. Neither appears if the policy has no deny or ask rule, unless Claude Code itself reports that it left the policy out. Their absence doesn't show that a host applies the policy, so the admin should still examine the server.